**Q: Our documents have numbered sections, house heading styles, and long comment threads. My understanding is that Claude in Word uses tracked changes and leaves the numbering intact. Do I have that right?**

You do. Claude for Word, part of Anthropic's Claude for Microsoft 365, edits with tracked changes, responds to comment threads, and updates content using company styles. It drafts new material under the same rules. If you point Claude at a brief, a dataset, or a thread, it drafts sections in your heading styles, populates tables in place, and keeps your numbering intact. The tracked changes are how its edits in Word are made reviewable.